**Q: I thought the Claude Enterprise MCP tunnel stack renews its TLS certificate for you. Is that still true when we issue the server cert ourselves on Docker Compose?**

It isn't. With the "Your own server certificate" option, the deployment runs no setup component and no renewal job, so you must renew the certificate before it expires.

Installation is manual as well. Check the server certificate first, and continue only if it passes. Then delete the `setup` service from `docker-compose.yaml` and, from the deployment directory, copy the certificate and key into `data/`:

```bash
sudo install -m 0600 -o 65532 -g 65532 /path/to/tls.crt /path/to/tls.key data/
```

That gives both files mode 0600 and owner 65532:65532, the user and group that the proxy container runs as.